A support manager is tired of patching the same bad answer one customer at a time, with no way to see which part of the system caused it. Rocket Money says its Claude-based financial agent, Rowan, lets the team find the cause. Rowan routes each request through a classifier to a subagent that does one job, and every failure was made traceable to the exact classifier or call at fault. Aaron Dignan, VP of Product & AI, put it this way: "We can trace the thread back to exactly where it went wrong—a specific classifier or a specific call—and fix it for everyone." A single fix therefore covers every user.